**Worked example: two callers and Humach's mAI Pilot**

This illustration follows two hypothetical callers to show which functions of mAI Pilot apply to each. mAI Pilot is the platform of Humach, a customer experience solutions provider, and its AI functions are powered by Claude in Amazon Bedrock.

**Before either call.** Custom Language Models (CLMs) have processed and indexed the client's own content into a tailored knowledge base for digital and human agents. Content Classification has categorized and organized large volumes of customer and business data for retrieval and analysis.

**Caller one has a repetitive request.** The Digital Voice Agent enables a natural language exchange over a voice channel. Self-service knowledge lets the caller find the answer without speaking to a live agent. The Claude customer case study on Humach reports that about 20% of calls were automated through customer adoption of AI-powered self-service options, and it headlines this as a 20% increase in customer support call automation. It also says that effective self-service was key, in a time of global service shortages, to preventing undesirable call experiences and customer dissatisfaction.

**Caller two has a complex problem.** A human agent handles it, with Live Agent Assistance summarizing information and providing relevant knowledge during the call. According to the case study, which names no model version, Claude's summaries and context-aware suggestions help Humach's agents resolve issues faster and more accurately while reducing repetitive tasks. This matches Humach's aim of moving human agents to more complex interactions, from which it expected higher job satisfaction, longer tenure and better customer experience.

**Insight from the interactions.** Sentiment Analysis analyzes customer interactions like these for insights on sentiment and satisfaction.